**Handing Claude an access token**

To let Claude call your APIs, your token endpoint answers the grant with `200` and JSON. Put the issued token in `access_token` and state how long it lasts in `expires_in`, counted in seconds. Sending `token_type` is optional; if it is there, the value is `Bearer`, and upper or lower case makes no difference to the comparison. That reply completes the exchange in a Claude Tag authorization server connection, where Claude swaps a short-lived identity token for an access token from an OAuth 2.0 server you run.